**Q: A coworker told me that using MCP tools with Claude always means running the server on our own machines. True?**

No. Several companies have deployed remote MCP servers, meaning servers that the company runs and that expose services and tools over the MCP protocol. As a developer on the Claude API, you connect to one of these existing deployments by using the Anthropic MCP connector API. The server is already deployed by its provider, so your part is making the connection. Keep in mind that these are third-party services: connect only to the ones you trust, and read a server's security practices and terms first.